# Decision guide: how should Claude change files in OneDrive and SharePoint?

An administrator of Claude for Government controls what the Microsoft 365 connector in Claude Desktop may change through two fields on the Config page's **Microsoft 365** card: **Access** (Microsoft Graph permissions) and **Optional tools**. Members use the connector in Chat; neither Cowork nor Advanced file analysis is required.

**Members only need to read.** Select no write permission. The connector remains read-only until one is chosen under **Access**.

**Members need Claude to manage files.** Select `Files.ReadWrite.All`. Claude can then create, replace, rename, move, copy and delete the files and folders that the member can edit in OneDrive and SharePoint.

**Members need sharing links or published pages.** `Files.ReadWrite.All` is again the permission, and the links it creates are for people in the agency's Microsoft tenant. Add **Sharing links** or **SharePoint lists and page publishing** under **Optional tools**.

**Members need list edits.** Select `Sites.ReadWrite.All`, which adds, edits and deletes SharePoint list items, together with **SharePoint lists and page publishing**.

Both optional tools are off by default and need Claude Desktop 19.9903.0 or later. Each selected permission must also be added and approved on the Entra app registration.

**One route lies outside this card.** The write permissions govern the connector only. In Cowork and Code, Claude can save files to a folder on the member's computer, and those files reach OneDrive if OneDrive syncs that folder. The **Allowed workspace folders** setting limits which folders members can pick.